The Zoom Accounts API has a canonical OpenAPI JSON document and a base URL, and both are recorded in the Accounts reference (`references/accounts.md`) of the Zoom plugin for Claude, in the anthropics/knowledge-work-plugins repository. According to that reference, they are:

```
OpenAPI JSON: https://developers.zoom.us/api-hub/accounts/methods/endpoints.json
Base URL:     https://api.zoom.us/v2
```

The first address is the canonical definition of the Accounts endpoints on the Zoom API Hub, and the second is the base URL for the API itself.